The environment service key, `ANTHROPIC_ENVIRONMENT_KEY`, authorizes a self-hosted worker in Claude Managed Agents (beta) to poll its environment's work queue and submit results back to sessions. Anthropic can detect anomalous patterns in usage, but it cannot know that this key has been compromised. Acting on a possible leak is therefore the operator's job. On any suspicion that the key leaked, revoke it and generate a replacement immediately, without waiting for Anthropic to raise the matter.